**The `--out` and `-Out` options of the Claude Office add-in export scripts**

`--out` on macOS and `-Out` on Windows name the folder where the export scripts of Anthropic's `claude-for-msft-365-install` plugin write a copy of the Claude Office add-in's data. The macOS example runs the script in parentheses under `umask 077` and writes to `~/claude-export`. The Windows example writes to `claude-export` under `$env:USERPROFILE`.

```bash
(umask 077; ./scripts/export-addin-data.sh --out ~/claude-export)
```
```powershell
.\scripts\export-addin-data.ps1 -Out "$env:USERPROFILE\claude-export"
```